`async_tools: {type: "enabled"}` frees a Claude Managed Agents agent to keep working and to read messages while its tool calls are still running. New sessions should set it. The option is off when omitted and is create-only, so it belongs in the session creation request. Enabling it also changes how the client answers tool calls, which client code must account for. In TypeScript:

```ts
const session = await client.beta.sessions.create({
  agent: agent.id,
  environment_id: environmentId,
  async_tools: { type: "enabled" },
});
```